`input_tokens_per_minute` and `input_tokens_per_minute_cache_aware` are two limiter types for workspace rate limits on the Claude API, used as the `type` in a beta Set Workspace Rate Limits request. The first counts every input token, with cache reads included. The second leaves cache reads out of its count. On current models, the organization's input-token limit usually has the `input_tokens_per_minute_cache_aware` type.